`Path("private-key.pem").read_text()` loads the RSA key for an `oauth2_jwt_bearer` credential in this Python SDK call to the Claude Tag API, a beta for Claude Enterprise organizations only. The first argument, which starts with `capp_`, is the ID of the Bundle that receives the credential. The last line prints the new credential's ID.

```python
from pathlib import Path

import anthropic

client = anthropic.Anthropic()

credential = client.beta.organization.claude_tag.bundles.credentials.create(
    "capp_011CZkZjLP1cWxj5EtMmdgbq",
    display_name="Customer records",
    allowed_hosts=["crm.example.com"],
    auth={
        "type": "oauth2_jwt_bearer",
        "private_key": Path("private-key.pem").read_text(),
        "token_endpoint": "https://login.example.com/oauth2/token",
        "issuer": "crm-client",
        "audience": "https://login.example.com",
    },
)

print(credential.id)
```